Folders that Claude Desktop's migration to Claude Enterprise leaves out don't come back when the folder list is changed later, so users have to attach them again. A test on a small group catches this early: on a few computers, open a migrated project, open a session in it, and check that the files are present. The check is called for whenever the policy or profile sets `allowedWorkspaceFolders`. It belongs to the staged rollout, which covers a few computers per operating system before all the others.